While wiring up a release-notes generator, a developer wants the agent both to have the repository's files and to call GitHub's MCP tools. He has stored a GitHub login once and wonders whether there is a second place to fill in. In Claude Managed Agents (beta) there are two places. The GitHub MCP credential lives in a vault, a store of MCP server credentials that the session attaches with `vaultIDs`. The mounted repository is a `github_repository` session resource, and it carries its own `authorization_token`. A PHP session that uses both sets each one:

```php
$session = $client->beta->sessions->create(
    agent: $agent->id,
    environmentID: $environment->id,
    asyncTools: ['type' => 'enabled'],
    vaultIDs: [$vault->id], // GitHub MCP credential
    resources: [[
        'type' => 'github_repository',
        'url' => 'https://github.com/org/repo',
        'mount_path' => '/workspace/repo',
        'authorization_token' => 'ghp_your_github_token', // repository token
    ]],
);
```